**What to do first when an MCP client needs an extension**

Before declaring any capability or implementing protocol requirements, the builder of a Model Context Protocol (MCP) client should read the specification of the extension to be supported. That review opens the four-step process for adding extension support. Specifications can be found in repositories under the modelcontextprotocol organization on GitHub; two examples are github.com/modelcontextprotocol/ext-apps, called `ext-apps`, and github.com/modelcontextprotocol/ext-auth, called `ext-auth`.